Last month a patent search company compared a new client with Anthropic's file of qualifying companies. Anthropic has since published a newer edition, and the administrator now wants to flag the client by hand in the browser.

The Claude Console supports this for Enterprise Frontier Safeguards (EFS), provided the person is an Organization Admin. On the User profiles page at https://platform.claude.com/user-profiles, she follows **Add user profile** for a client that has no profile yet. For one that already has a profile, she opens it and turns on **EFS eligible**.

The edition needs attention. Under **Eligibility list version**, the newest list is preselected, so she must pick last month's version herself, since that is the one she matched against. A customer who buys API access from the platform needs a profile created with the API instead.